Could a principal still archive a workspace on Claude Platform on AWS after an IAM policy denies `aws-external-anthropic:Delete*`? Yes: that wildcard does not cover the archive route, `POST /v1/organizations/workspaces/{id}/archive`, and archiving is the only removal that workspaces support. To close off all write routes under `/v1/organizations/workspaces`, the deny must include creation, updates, and archiving, which correspond to `CreateWorkspace`, `UpdateWorkspace`, and `ArchiveWorkspace`.